**Dropping the branch segment outside a repository in Claude Code's status line**

In a folder that isn't a git repository, Claude Code's multi-line status line example prints no branch segment in the bottom bar. Python catches the failure with try/except, Node.js does so with try/catch, and both silence stderr. Bash instead runs `git rev-parse --git-dir > /dev/null 2>&1` as a check beforehand. Inside a repository, all three get the name from `git branch --show-current`. The Python version:

```python
try:
    branch = subprocess.check_output(['git', 'branch', '--show-current'], text=True, stderr=subprocess.DEVNULL).strip()
    branch = f" | 🌿 {branch}" if branch else ""
except:
    branch = ""
```